An operations manager at a plaintiff law firm goes home each evening knowing that thousands of open matters sit untouched until morning, and he wonders which heavy jobs software could really carry. Anthropic's case study on Eve Legal, an AI-native platform for plaintiff-side firms, lists the ones that Claude runs there. Claude analyzes a firm's operations and lawyer performance. It dissects case files that stretch to 70,000 pages. It drafts demand letters in each firm's house style. For his overnight gap, Claude also monitors thousands of cases across a firm each night and deploys agents based on the findings. Eve's CEO and Co-Founder Jay Madheswaran described the result this way: "when you wake up, you're approving legal work that has been done overnight."